**Q: Anthropic's "no change" cache baseline can't be realistic, since real chats add a turn each time. Doesn't that skew the cost?**

Only slightly, for a short turn. The October 2026 test ran on the Messages API with Claude Fable 5.1, Claude Opus 5.5, Claude Sonnet 5.5, and Claude Haiku 5.5, using a conversation of about 101,000 tokens in the 5-minute prompt cache. You're right that the unchanged request wasn't a fresh turn: it repeated an earlier request byte for byte, read all the tokens from the cache, and wrote none. A new turn of about 25 tokens adds under $0.001 to the prompt-side cost at list prices.